**Decision guide: delete, compare, rename, or keep a one-value `Type`**

Upgrading to Claude API version `2026-10-21` turns required single-value fields into constants. This guide covers the C# SDK v13, the Go SDK v2, and the `ant` CLI v2, where the affected names are mostly in the beta APIs.

**Setting a required `Type` while building a request: delete it.** The C# constructor fills it in, and Go marshals the one value for an omitted field.

```csharp
new BetaManagedAgentsTextBlock { Text = "Hello Claude!" };
```

```go
anthropic.BetaManagedAgentsTextBlockParam{Text: "Hello Claude!"}
```

C# also accepts `new BetaManagedAgentsTextBlock("Hello Claude!")`, since classes reduced to one required property get a constructor taking it.

**Nothing left to set after the deletion: use the empty form.** Write `new BetaManagedAgentsAlwaysAllowPolicy()` in C#. Go offers `NewBetaManagedAgentsAlwaysAllowPolicyParam()`, or, as a union member, `OfAlwaysAllow: &anthropic.BetaManagedAgentsAlwaysAllowPolicyParam{}`.

**Reading the `Type` of a response: compare with the string.** C# code checks `message.Type.GetString() == "agent.message"` where v12 compared `message.Type.Value()` with `BetaManagedAgentsAgentMessageEventType.AgentMessage`. Go code tests against `"agent.message"` directly.

**Separating union variants in C#: change nothing.** `TryPick*`, `Switch`, and `Match` carry over intact.

**Working with an optional property: keep the enum, then check its name.** `BetaManagedAgentsGlobToolConfigParams.Type` is one C# example that retains it. Two C# enums need renaming: `BetaPackagesType` to `Anthropic.Models.Beta.Environments.Type`, and `BetaManagedAgentsBashToolConfigParamsType` to `Anthropic.Models.Beta.Agents.Type`.

**Passing `--type file` to `ant beta:sessions:resources add`: either choice works.** CLI v2 sends `file` automatically because no other value is possible there, and commands that keep the flag continue to succeed.